A workflow solution from Claude may sound good yet not match what a nonprofit can manage. If the team is restricted to free tools, lacks technical staff, or includes people new to AI, the user can say so in the same Claude.ai conversation and request a simpler, more accessible version. Claude Academy's workflow improvement planner calls this adjustment step "Refine for your constraints."